An associate general counsel at a logistics company is reviewing withheld documents when the search for a local court rule comes back nearly empty. What choices does she have?

When coverage in the configured research tool is thin, the privilege-log-review skill from the litigation-legal plugin in Anthropic's claude-for-legal repository tells Claude to state how many results came back from which tool, name the rule or doctrine with thin coverage, and offer four options:

1. Broaden the search query.
2. Try a different research tool.
3. Search the web, with results tagged `[web search — verify]`; these should be checked against a primary source before anyone relies on them.
4. Leave the `[UNCERTAIN]` marker and stop there.

Claude's message ends with "Which would you like?" The choice belongs to the attorney, because the skill leaves the acceptance of lower-confidence sources to a lawyer.